Once an app has stored the `invite_`-prefixed ID that came back from creating a Claude Enterprise invite, it can look up that one record without listing the rest. A key with `read:members` is sufficient for the lookup. In the Python SDK, where `client = anthropic.Anthropic()`, the code is:

```python
invite = client.organization.invites.retrieve("invite_01QrStUvWxYzAbCdEfGhIj")
print(f"id: {invite.id}")
```

The Admin API endpoint behind it is `GET /v1/organizations/invites/{invite_id}`.